**Blameless review: the pricing report with no prices**

*Background.* In this teaching scenario, a team uses Claude Managed Agents through the Python SDK to collect competitors' current prices. The session ran in a cloud environment with `limited` networking, and two attempts produced nothing usable.

*First cause.* The agent definition was copied from a coding agent. Its `agent_toolset_20260401` entry, the built-in toolset, switched tools off by name in the `configs` list:

```python
"configs": [
    {"name": "web_fetch", "enabled": False},
    {"name": "web_search", "enabled": False},
],
```

That setting disables both web tools. A job that reads live prices needs both `web_search` and `web_fetch` set to `enabled: true`, so the team turned them on.

*Second cause.* The rerun was just as empty. Under `limited` networking the web tools reach only the hosts named in `allowed_hosts`, and the environment named none. In that state neither tool returns a page or a search result.

*Remedy.* The team listed the sites the job reads in `allowed_hosts`. They recorded one side effect: a listed host is open to the sandbox as well as to the web tools.

*Option considered and declined.* One engineer proposed `unrestricted`, the other networking mode, which exists for jobs whose sites can't be listed in advance. It grants full egress to the entire sandbox, not only to the two web tools, so secrets and sensitive files must stay out of a sandbox that uses it. It is a choice to put to the job's owner together with that warning, not one to make on their behalf. Here the competitors' sites were known beforehand, so `limited` with a host list was sufficient.